Getting an HTML page or a small static site from an AI onto the web, at an address of its own, is the purpose of a plugin in the Claude marketplace. By the account in its listing, this takes one step, after which the page or site is online and ready to share. The plugin covers hosting as well as publishing, and its name is Build Once AI Pages.